**Q: I expected an expired Sign in with Claude refresh token to come back with its own "expired" error so I could show a different message. Which code is it?**

It's `invalid_grant`, and expiry shares that code with other causes. In Sign in with Claude (beta), a refresh with an expired refresh token gets the same error as a refresh after the user unlinked your app or clicked **Log out of all devices** on claude.ai. A replaced refresh token gets it too. Write a message that fits all of these causes, mark the user as signed out, and offer a new sign-in with offline access, which lets your app keep its access. If each device holds its own tokens, wait for the user to start that sign-in, because it ends their tokens on other devices.